A game studio's bug-triage agent has a graphics specialist and an audio specialist to call on. The studio wants delegation confined to those two, so an engineer turns off improvised helpers before adding the specialists to the configuration, and the request fails with a 400.

The setting involved is `subagents.inline_agents` in the `multiagent_20261001` block of Claude Managed Agents (beta, not on Amazon Bedrock). It defaults to `{"type": "enabled"}`, which lets the agent also delegate to agents it defines itself. When it is `{"type": "disabled"}`, the roster, meaning the list of existing agents in `subagents.predefined_agents`, needs at least one agent. An empty roster caused the error.

The fix is to send both settings, with the two specialists in the list:

```text
subagents: {"type": "enabled", "predefined_agents": [...], "inline_agents": {"type": "disabled"}}
```